**Q: From years of maintaining PHP libraries, I treat any type change as major-version material. Does the Anthropic PHP SDK promise the same?**

Not for docblocks. The Anthropic PHP SDK (`anthropic-ai/sdk`) follows SemVer conventions, and its policy classifies one kind of type change explicitly: improvements to the PHPDoc type definitions are considered non-breaking. PHPDoc types are the annotations written in comments, and they have no effect at runtime. Because such an improvement isn't counted as breaking, it doesn't have to wait for a new major version, and you may meet it in a smaller update. The carve-out is worded for the non-runtime PHPDoc definitions only.